`chat-file-download-progress` is the Zoom Video SDK for Web event that reports how a chat file download is advancing. Its payload contains `fileName`, `progress`, `status` and `fileBlob`. The file counts as ready when two conditions hold together: `status` equals `'success'` and `fileBlob` is present.

```javascript
client.on('chat-file-download-progress', (payload) => {
  const { fileName, progress, status, fileBlob } = payload;

  console.log(`Download ${fileName}: ${progress}%`);

  if (status === 'success' && fileBlob) {
    const url = URL.createObjectURL(fileBlob);
  }
});
```